Every `anthropic_beta_agent` resource, which the Anthropic Terraform provider uses to manage a Claude Managed Agents agent through a beta API, carries a `version` attribute. Its first value is 1. Changing the agent publishes a new version, so each apply that modifies the agent raises the number. Other parts of a configuration can read the attribute by reference, as this expression does for an agent resource named `researcher`:

```hcl
anthropic_beta_agent.researcher.version
```